An on-call engineer, Oskar, needs to ship a hotfix at midnight. Claude has left two minor comments on the pull request, and he isn't sure whether he can merge while they're unanswered.

Code Review, Claude's managed review service for GitHub pull requests, doesn't stop him. A pull request can be merged with findings still open, unless the repository's own rules block the merge. The rule to look for is in GitHub branch protection. If the branch protection requires conversation resolution before merging, then the thread of each Code Review finding has to be resolved first. Where that rule is on, Oskar resolves both threads on GitHub and then merges. If the repository has no rule that blocks the merge, he can merge now and leave the two findings open.